Kenji is the finance manager at a river conservation group and, by default, the person in charge of its Claude Team account. He keeps postponing written rules for staff AI use because he pictures weeks of committee meetings.

Claude Academy's nonprofit tutorial on data handling and AI use policy asks much less of a Team plan. The setup takes about 30 minutes of the admin's own time, and the work falls mostly to that admin, who should hold the Owner or Primary Owner role. Two other contributions are needed. In Phase 2, Kenji sends three questions to staff and allows a few days for their answers. At the end, whoever leads the organization signs the policy. He can block out half an hour in total, leave several days for replies, and book a moment with the executive director for the signature.